**The stages an application passes through in hiring-screener**

The hiring-screener skill, part of Anthropic's small-business plugin, directs Claude to handle job applications in the following order.

**Stage 1, before scoring.** An anonymization pass removes or sets aside the name, contact details, photo, address, graduation dates, school names and any personal detail unrelated to the work. Job titles, employers, tenure lengths, described responsibilities, tools and systems, certifications and stated availability remain.

**Stage 2, scoring.** The stripped version is scored against the rubric, meaning the requirements in the job post. For each criterion Claude is told to find the line in the application that speaks to it and quote it. A criterion the resume does not address gets a dash.

**Stage 3, sorting.** A candidate whose must-have or heavily weighted criteria came back as dashes goes into the "cannot assess" band and stays out of the rejection pile. The skill's guidance says these candidates are usually a two-line email away from a decision.

**Stage 4, presentation.** Identity returns only when the ranking is done. Every candidate the owner sees carries a score per criterion and the quote behind it. That format lets the owner disagree specifically, makes the process explainable to a candidate who asks why, and exposes any score that has nothing to quote.

**Stage 5, the decision.** The skill's output is an ordered, evidenced list, and it hires no one. The owner decides, drawing on context found in no resume or rubric: a trusted reference, how the role fits the crew, and what happened in the interview.